Section 8, headed "Notification," of the Individual Contributor License Agreement v2.2 for the k12-teacher-skills project places a reporting duty on each contributor. The contributor agrees to notify Anthropic, PBC, which owns and manages the project, of any facts or circumstances they become aware of that would make their representations inaccurate in any respect. Representations elsewhere in the agreement include being legally entitled to grant the license (Section 4) and each Contribution being the contributor's original creation (Section 5).